# Troubleshooting: an MCP Inspector flag behaves differently in another client

The `mcp-inspector` launcher runs one of three clients (web by default, CLI with `--cli`, TUI with `--tui`), and several flags diverge between them.

**`--server` seems to do nothing.** The flag `--server <name>` picks one named server out of a catalog or config file, but only the CLI performs the selection. The web client accepts the flag, notes that it is ignored, and lists every server.

**`--server` gives an unknown-option error.** The TUI does not define it. Remove the flag and choose the server interactively.

**`--header` is rejected next to `--catalog` or `--config`.** The repeatable `--header "Name: Value"` sets HTTP headers for an HTTP/SSE server. On the web client it requires an ad-hoc HTTP/SSE server, meaning one named on the command line instead of in a file. Either switch to an ad-hoc URL or use the CLI or TUI, which apply headers on top of the file's settings.

```bash
# web client, ad-hoc server
mcp-inspector --server-url https://api.example.com/mcp --transport http --header "X-Team: blue"
# TUI, file plus header
mcp-inspector --tui --config ./mcp.json --header "X-Team: blue"
```

**`--protocol-era` is rejected next to a file.** The same web-client rule applies. The flag names the protocol era to negotiate (`legacy`, `auto`, or `modern`) and needs an ad-hoc target on the web. The CLI and TUI also let it override the file's `protocolEra`.

**`--help` does not show a client's flags.** Without a mode flag, `-h` / `--help` prints the launcher's own help and exits. Add the mode, as in `mcp-inspector --cli --help`. When checking the installed version, `-V` / `--version` is always forwarded, so `mcp-inspector -V` answers through the web client and `mcp-inspector --cli -V` through the CLI.